**Comparison: 7-day and 28-day velocity in the inventory-planner skill**

Velocity means units sold per day. The inventory-planner skill in Anthropic's Small Business plugin calculates it over two windows for every item and uses the results for different purposes.

| | 7-day velocity | 28-day velocity |
|---|---|---|
| Period measured | The last week | Four weeks |
| What it shows | What is happening now | The stable baseline |
| Sets the stockout date | When it is the higher rate | When it is the higher rate |
| Sets the order size | No | Yes |

**When the rates disagree.** The skill reads a gap between the two as information. If an item sells at three times its 28-day rate this week, it is either trending or it had one bulk order, and each case calls for a different response.

**Timing uses the higher rate.** To project a stockout date, the skill divides stock on hand by whichever daily velocity is larger. Its reasoning is that an early estimate costs little while a late one loses the sale. Where velocity is unreliable, as with a new item that has two weeks of history or one whose sales were interrupted, no date is stated and the item is named under "not enough history."

**Quantity uses the 28-day rate.** The default target is 60 days of cover plus the vendor's lead time, adjusted afterward for pack size, minimum order quantity and stock already on order. Lead time is added because goods must last from the day they land until the next order lands; omitting it leaves the item short by exactly that many days each cycle. The faster rate is not used here, because a 60-day order built on a one-week spike puts cash into excess stock.

Each line of the recommendation names both rates.